Microsoft Foundry does not have one fixed location for Claude Code's prompt cache. Caching takes place server-side in the infrastructure that serves the model, and on Foundry that is set by the deployment's hosting option. A Hosted on Azure deployment is served on Azure infrastructure, while a Hosted on Anthropic deployment is served on Anthropic's infrastructure.